# Code review: a Managed Agents environment for a support agent

A pull request adds this Python code for Claude Managed Agents (beta). The agent reads a help center with `web_fetch`, while the team's application performs order lookups itself.

```python
environment = client.beta.environments.create(
    name="support-agent",
    config={"type": "cloud"},
)
```

**Comment 1.** The config has no `networking` object. Leaving it out of a create request might produce `unrestricted` networking, so it should be stated every time, as `limited` with only the necessary hosts.

The author's revision:

```python
config={
    "type": "cloud",
    "networking": {
        "type": "limited",
        "allowed_hosts": ["*.example.com"],
    },
},
```

**Comment 2.** Please drop the `*.` wildcard. Entries should be hosts that we run or trust, with no wildcards and no shared-hosting domain open to public publishing.

**Comment 3.** The width of the list matters because access is granted per host and never per operation. Once a host is allowed, the sandbox can upload to it, by `git push` or by publishing a package, for instance. It can also use whatever credential a command supplies, including one planted in text that the agent reads. A prompt injection could therefore move files out through any reachable host.

**Approved version.** The application handles the order lookup, so the help center is the single entry.

```python
environment = client.beta.environments.create(
    name="support-agent",
    config={
        "type": "cloud",
        "networking": {
            "type": "limited",
            "allowed_hosts": ["help.example.com"],
        },
    },
)
```